"There is no key to paste," says a developer at a language-learning app. She wants Claude in Slack to reach the team's design tool, which uses an OAuth sign-in, along with a public dictionary API and the app's GitHub code. She had planned to store a secret for each one.

None of the three calls for a credential in a Claude Tag Bundle. Bundle credentials, which the Claude Tag API manages (beta, Claude Enterprise organizations only), suit services that take an API key, a password or a private key. Her cases go elsewhere:

- **Design tool:** a service that uses another method, such as an OAuth sign-in or a client secret, needs a connector added to the Bundle in claude.ai.
- **Dictionary API:** a service that needs no credential only needs its host allowed.
- **GitHub:** add the repositories to the Bundle.